After an update to a member-owned plugin syncs from Git, the member may stay on the version they already had for a while. The update can be waiting for its content scan. This behavior was announced on January 7, 2027 and reaches organizations gradually, so it may arrive in one organization before another. It matters to developers who use the Plugins API: any code that picks the latest version and reports it as the served version needs to be changed.